The workshop "Ship your first Managed Agent," part of Code w/ Claude 2026 in San Francisco, had attendees build and ship a working incident-investigator agent on Anthropic's Managed Agents platform. According to the session description, the whole build fit in six functions. Within them, attendees defined an Agent, an Environment and a Session, streamed events, and wired up custom tools.